**I want one Claude API key that works across several of our workspaces. Is that possible, and how does the API know which workspace I mean?**

It's possible with a personal or service account key scoped to the organization. Because such a key works in several workspaces, you have to say which one on each Claude API request by sending the workspace's ID in the `anthropic-workspace-id` header:

```http
POST /v1/messages
Authorization: Bearer YOUR_API_KEY
anthropic-version: 2026-10-21
anthropic-workspace-id: YOUR_WORKSPACE_ID
content-type: application/json
```

The key reaches the workspaces where its owner's role allows API use. Leave the header off Admin API requests, since those refuse it. A key scoped to a single workspace can omit the header.